**Telemetry that shows the session but not the person**

An administrator can open a custom OpenTelemetry collector, find a session's prompts and tool calls from Excel, PowerPoint, Word, or Outlook, and still see nothing that says who ran it. A `file.upload` span, for example, carries `session.id` but lacks `user.email` in this situation. Claude for M365 behaves this way when the sign-in method is something other than a Claude account or Claude for Government: under that condition, its spans leave the user unnamed.